**Q: Some of our reps use Dialpad and others record with Fathom. I believe Zapier for Sales can get both into the CRM. Correct?**

Correct. The call-logging component of the Zapier for Sales plugin, as described on the Claude marketplace, pulls call notes and transcripts through Zapier from five services: Plaud, Fathom, Fireflies.ai, Aircall and Dialpad. Both of yours are on that list. After pulling the material, call-logging logs summaries in the CRM as either notes or tasks. The component is meant for requests such as "log my calls to Salesforce", so a rep can ask in those words to have call summaries recorded.